**A Windows credential script and a list of permitted plugin servers**

Devon's game studio is adding Windows workstations, and he has written a Windows version of the script that supplies Claude Desktop's inference credential. He also wants to list which tool servers from plugins are allowed.

Both needs match managed configuration keys that Claude Desktop v2.2553.0 (2026-09-17) added. `inferenceCredentialHelperWindows` is a string holding the helper script for Windows. `allowedPluginMcpServers` is an object array of allowed plugin MCP (Model Context Protocol) servers, and each entry has a `serverUrl`.

Devon would use those MDM names for plist or registry deployment. His studio delivers settings through bootstrap remote configuration, so he uses the JSON form, which also applies to local files:

```json
{
  "inference": {
    "credential": {
      "commandWindows": "<string>"
    }
  },
  "mcp": {
    "allowedPluginServers": [
      {
        "serverUrl": "<string>"
      }
    ]
  }
}
```

He replaces each placeholder with his own value and adds one object per server.